**Last output already went out in a `running` result. Close the async call with empty content?**

The Claude API allows it: a `completed` result with no `content` is accepted. It's still the weaker choice, because Claude might respond by calling `wait`, the tool it uses to hold for results from running calls, expecting more output.

End the call with a final result that has a short sentence in it:

```json
{
  "type": "tool_result",
  "tool_use_id": "toolu_01",
  "content": "Job 12 has finished.",
  "status": "completed"
}
```

There's no need to repeat the output that the earlier running result delivered. The job ID and a statement that the work is done are enough.